Students in a second-grade class can often reach an answer but go quiet when asked to explain it. Their teacher would like ready-made sentence openers printed on the page to get them talking and writing about their thinking.

The math worksheet outline in Anthropic's `k12-lesson-differentiation` skill includes two such supports. They sit in the Vocabulary section, under the line "You can use these sentence supports:":

```markdown
- "I know ____ and ____. The part I don't know is ____."
- "My strategy was ______ because ______."
```

The first has a student name what is known and what is missing; the second asks for a strategy and a reason. Sentence frames appear on all three tiered worksheets, for students below, at and above grade level, because the skill applies these supports across every tier and not to the Below tier alone.